Crawling a client's whole website for broken links takes an SEO assistant's custom tool twelve minutes. All that time, the assistant, built on Claude Fable 5, can't fetch keyword data or respond when the marketer asks something new. The developer asks what would have to change structurally.

The answer is the number of results per call. An ordinary tool call receives one result, and the conversation halts until it comes. With async tools on the Claude Messages API, a call receives more than one, so the conversation proceeds while the tool works.

The application gives the crawl an immediate `tool_result` block with `status: "running"` and later a second `tool_result` block holding the link report. Between the two, Claude can call the keyword tool, tell the marketer what is happening, and answer the marketer's next message.